Editing `tools` after Claude Fable 5.2 has produced thinking blocks makes later requests that return those blocks fail the prefix check with a 400 error, because the check expects an append-only history. A safer route is to state the addition or removal in a `role: "system"` message. For tools named by reference, the `mid-conversation-tool-changes-2026-07-01` header works where the platform supports it. On Microsoft Foundry, Claude Models on Google Cloud (Anthropic managed), Claude Platform on AWS, and the Claude API, the header to send is `inline-tools-2026-09-15`. This beta feature is called mid-conversation tool changes.